**Supporting files in a Claude Code skill**

Supporting files are the extra files that sit in a Claude Code skill's directory next to `SKILL.md`, the required instruction file. A skill named `my-skill` might hold `reference.md` with detailed API docs, `examples.md` with usage examples, and `scripts/helper.py` as a utility script. Once those files carry the detail, `SKILL.md` can stick to overview and navigation. Claude reaches the detailed material only when it needs it, so large reference docs, API specifications and example collections don't have to enter context on every run of the skill.